**Finding the path behind a Claude Code permission failure**

To learn which location blocked a Claude Code install, read the error itself: a permissions failure reports the path the installer was unable to create or write to. Checking directory permissions is mainly a macOS and Linux task. It seldom matters on Windows, because the install there goes into a location the user can write to by default, namely `%USERPROFILE%`.